**Why integrity checks fail on healthy Claude add-in databases**

Someone inspecting a macOS export of Claude Office add-in data, made with the claude-for-msft-365-install plugin's script, might try `PRAGMA integrity_check` or `SELECT count(*)` in the `sqlite3` CLI and see both fail. That failure is no evidence of a damaged copy, because the original database in Office's storage fails in exactly the same way. The cause is a collation that WebKit, the browser engine behind the add-in on macOS, registers only while it runs, and the CLI cannot register it. The resulting message reads `no such collation sequence: IDBKEY`.